A tabletop-game startup's story-running agent plays campaigns that last dozens of turns, and the developer wants the model to keep the thinking it did earlier in a session. The agent runs on a self-hosted Claude Managed Agents server that calls a company gateway with `format: anthropic-messages`.

The setting for this is `inference.thinking_binding`, and it comes second. First, check that the gateway forwards the `anthropic-beta` header and the `thinking.block_binding` request field. If it doesn't, turns can fail. Once the gateway's owners confirm both, set the value to `true`:

```yaml
inference:
  provider: gateway
  thinking_binding: true
  gateway:
    url: "https://llm-gateway.example.com/v1/messages"
    format: anthropic-messages
    model_map:
      claude-opus-5-6: "corp-claude-opus"
```

The gateway should forward the header whole. After the settings file changes, restart the servers so that the change applies.